# How to run a Claude Code session from first prompt to sign-out

These steps use improvements that arrived in Claude Code 2.1.326 on November 16, 2026.

1. **Read the folder trust prompt.** When you launch Claude Code in a folder it asks you to trust, check the file names it lists. The release made the prompt name the project settings files Claude Code will load, and at launch it marked which files run commands. The prompt shown by `/cd` was given the file names too, while the marking was added at launch.

2. **Repair broken JSON.** If a settings file or `.mcp.json` fails to parse, go to the line and column in the error, which 2.1.326 added.

3. **Run `/doctor` if something still looks wrong.** It was changed to report findings while it works, so you do not have to wait in silence for the full report.

4. **Follow along from another device.** With Remote Control, replies were made to stream to your phone or browser as they are written. The change covered sessions from Claude Desktop, from VS Code and from `claude remote-control`.

5. **Sign out.** Type `/logout` in the terminal session, or run:

   ```
   claude auth logout
   ```

   Both were improved to retry revoking the login. Read the output before closing the terminal: when the server doesn't confirm the revocation, the message says where to revoke the login.